Suppose someone opens your app, explains what they need, and wants a recommendation. The agent can run a catalog search, weigh the finalists, and offer a shortlist. If the request is a goal, such as an event, a room, or a trip, it plans matching items within a budget. It then loads the cart and passes the customer to your checkout. Return, delivery, order, and policy questions draw on your policy and order systems, and details the customer asked it to keep carry into future sessions. That is the shopping agent in the open-source Claude for commerce blueprint.